A founder faces four jobs in one week: hire a salesperson, get an agreement signed, follow up with prospects, and publicize a new product. Claude Duet, Anthropic's app where Claude works as a proactive agent, can help with all four by using connectors and plugins from the Claude Marketplace, which link it to business tools. For the hire, it can draft a job posting and post it to LinkedIn once the founder edits and approves it. For the contract, it can help prepare agreements and send them for review and signature through Docusign. For the prospects, it can draft follow-up emails using the contact and deal history in HubSpot. For the publicity, it can turn the product launch into a social campaign in Canva.